Suppose an application sends Claude an uploaded file and wants it processed, the numbers analyzed and the outcome turned into a visualization, without leaving the API conversation. Claude can write a script to a file, run it with a Bash command, view what it produced and edit the script if needed. That work takes place in a secure container that is sandboxed, and the Claude API feature that provides it is the code execution tool. The same tool handles complex calculations and system commands.